`refusal` and `model_context_window_exceeded` are two Messages API stop reasons that code must handle when it migrates from Claude Haiku 3.5 or Claude Haiku 3 to Claude Haiku 5.5. The same migration has two more items. Code that matches string parameters of tool calls exactly has to allow for trailing newlines, and the prompts written for the older model should be reviewed.